**I handle IT for a company on an Enterprise plan. Is Claude in Chrome purely each employee's choice, with nothing for me to control?**

No, admins have organization-level controls. On Team and Enterprise plans, an admin can turn the Claude in Chrome extension on or off for the whole organization. Admins can also set site allowlists and blocklists, meaning lists of sites that are permitted and sites that are barred for the extension. Anthropic sums this up as "Admins decide for the organization," so both whether the extension is available and which sites are allowed or blocked can be settled centrally on those two plans.